A first-year history teacher opens a plan and finds most of a page of unbroken explanation under one heading, with no obvious place to start. What would keep a generated plan from looking like that? Anthropic's `k12-lesson-differentiation` skill, which adapts an existing lesson into tiered versions, sets a ceiling in the density rules of its output contract. Any section that runs past about half a page of continuous prose must be restructured. The skill names three ways to do it: convert the material to a table, convert it to bullets, or split it into two sections. Timing is part of the requirement, since the restructuring has to happen before any document is made. The rule is a hard requirement that holds for every document the skill produces.